**Q: What are hooks good for while Claude Code is actually implementing stuff?**

A hook is a deterministic check that runs on each action matching it, and build-phase hooks have four typical jobs. They can block edits to protected paths, for example generated classes or a frozen package. They can run the formatter and linter after file edits, which stops drift from accumulating. They can keep credentials out of the diff. And they can back any skill whose policy must hold without exception, since a skill alone is advisory. Keep these hooks fast and scoped to the changed file. A hook that runs after an edit cannot undo that edit.